**The ending `should go through` on a Claude Code artifact message**

A stopped repeat publish can report that the artifact hasn't changed in the meantime. Under the Artifact tool call, Claude Code shows one of these lines:

```text
Not published: Claude sent the same content again after a newer version of the artifact turned it away. The artifact hasn't changed since, so publishing it once more should go through.
Not published: Claude sent its changes again over the same file after a newer version of the artifact turned them away. The artifact hasn't changed since, so publishing once more should go through.
```

If Claude stopped there, ask it to publish again.